**Two large projects in one request**

Two new-experience projects holding 3,000 sessions each can't share a Claude Compliance API remote session request, because the 5,000-session ceiling applies to their combined total and the call fails with a 400. An eleventh project ID, a project whose `is_coordinated` isn't `true` in List projects, an added `user_ids[]` filter or a scope wider than one organization fails the same way. These limits govern `project_ids[]`, the Claude Enterprise filter that takes between 1 and 10 projects.